A systems programmer wrapping Zoom's native SDK for a C# app on Windows needs somewhere for native callbacks to land before they reach managed code. The callback bridging pattern in "SDK Wrappers and GUI Integration," a guide in the Zoom plugin of Anthropic's knowledge-work-plugins repository, uses an unmanaged singleton class, `NativeEventHandler`. It is obtained through a static `GetInst()`:

```cpp
class NativeEventHandler {
public:
    static NativeEventHandler& GetInst() {
        static NativeEventHandler inst;
        return inst;
    }

    void onSessionJoin() {
        ZoomSDKManager::Instance->OnSessionStatusChanged("Joined", "Session joined successfully");
    }
};
```

Its methods forward to the managed C++/CLI wrapper, `ZoomSDKManager`. In the example, `onSessionJoin()` calls `ZoomSDKManager::Instance->OnSessionStatusChanged(...)` with the status "Joined" and the message "Session joined successfully". That bridge method raises the wrapper's `SessionStatusChanged` event, which C# code can subscribe to. The native callback is attached to the handler with `std::bind`.